**Why did `web_search_count` go up for days I already exported?**

*I re-pulled late-November data from List User Activity in the Claude Enterprise Analytics API, and the web search numbers are higher than in my first export. Is this a bug?*

It's the fix for one, announced November 23, 2026. The top-level `web_search_count` didn't count every search tool that Claude uses in chats, so some searches were missing. They are included now, which can raise the number, and most of the added searches come from Chat and Cowork unified. The correction covers data for November 17, 2026 (UTC) and later, so figures you had already pulled for those days can differ. Earlier days aren't recounted.